**Where agent sessions show up in Console spending**

*Our team lead wants to know which agent burns the most tokens. I figured Claude Managed Agents was tracked separately from our normal API numbers. Where do I look?*

It isn't separate: usage from Managed Agents (beta) sessions counts toward your organization's totals in the Claude Console. You will find it included on two pages:

- **Usage**, at `platform.claude.com/spending/api-usage`
- **Cost**, at `platform.claude.com/spending/cost`

For your team lead's question, open the **Usage** page and set **Group by** to **Agent**. That breaks token usage down per agent, so you can compare agents directly in the Console without writing any code.